**Update, List versions and Archive**

Update, List versions and Archive are the lifecycle operations for an agent in Claude Managed Agents (beta), where an agent is a reusable, versioned configuration of model, system prompt, tools, MCP servers and skills. Update generates a new agent version when the configuration changes. List versions returns the full version history, which shows changes over time. Archive makes the agent read-only: new sessions cannot reference it, while existing sessions continue to run.